An `@` mention in Claude Code doesn't load the file behind a symbolic link when that file is probably a secret. To give Claude access on purpose, create a `Read` allow rule that covers the target file, and then repeat the `@` mention of the link. Take these steps only when you want Claude to see the file's contents. The notice for the skipped read is `not read: symlink to a likely secret`.